**`/big-bets`, Code Review, ultrareview and self-hosted environments under HIPAA**

`/big-bets`, Code Review, ultrareview, and self-hosted environments are unavailable in Claude Code for a Claude Enterprise organization with the unified HIPAA configuration applied. They stay unavailable even after an Owner turns cloud sessions on, and no setting turns them on. This differs from cloud sessions, cloud scheduled tasks, and Remote Control, each of which an Owner can enable once the unified configuration is applied.